**From an identity token to credentials in `/data`**

A tunnel token, a CA known to Anthropic and a server certificate can all be obtained in one automated run when an MCP tunnel on Claude Platform (research preview) uses programmatic access. The run signs in with Workload Identity Federation and uses `--api-url=https://api.anthropic.com` as its API address. Results are written to the directory chosen by `--output=dir:/data`, and `--token-version=1` is passed as well. Fetching the token, generating the CA and certificate, and registering the CA are the work of the setup component's `init` command.

```bash
docker compose run --rm setup
```